"No events this month, so nothing changed," reads the summary that a script at a flower delivery company generates from Claude's Security posture activities. The organization had the Compliance API switched off for part of that month.

The conclusion does not hold, because the absence of an activity in the Compliance API's Activity Feed is not a sign that nothing changed. Changes to attestations (recorded values for security controls) made while the Compliance API was off are missing, as are changes from before the feed began recording these activities for the organization. The feed never adds activities for either period later. On rare occasions, it also omits a change of any kind.

A summary of where things stand should draw on the Security posture results endpoint, which provides current results. That endpoint can omit a control that an activity names, so the script must tolerate a control seen only in the feed.